**Production deserves more headroom than anything else we run on Claude. If I type a huge token limit into its workspace override, does it get to exceed what the organization has?**

No. A workspace override in the Rate Limits API can't lift a workspace past its organization. The Set Workspace Rate Limits endpoint does accept and store an oversized number, which can be misleading, but the limit enforced is the lower of the override and the organization's value for that limiter type.

The response shows both figures. If `output_tokens_per_minute` comes back with `value` 2000000 and `org_limit` 800000, the workspace is held to 800,000. Timing matters as well: a change takes effect within about an hour, and the previous values keep limiting requests until then. More total capacity requires requesting higher organization limits.